An insurance broker's reporting service runs at full speed until Claude rejects a call, then pauses. The developer would rather ease off before the rejection arrives, and has been estimating usage with a local counter that ignores other teams' jobs.

The Claude Compliance API reports the shared budget itself once the key authenticates. Three response headers allow proactive throttling:

```http
anthropic-ratelimit-requests-limit: 600
anthropic-ratelimit-requests-remaining: 0
anthropic-ratelimit-requests-reset: 2026-04-21T14:38:25Z
```

The first is the per-minute request budget, the second is what is left in the current window, and the third is the RFC 3339 timestamp when the window resets and the full budget returns. The service can slow down as the remaining count falls. Two exceptions matter: Security posture responses, and remote session list responses with `order_by=updated_at`, can report their own limit instead.